The owner of a payments service has been told to "do some chaos testing" but has no idea which failures are worth simulating for his particular service. A generic checklist would cover cases that may not matter to it. Steadybit, the reliability and chaos engineering platform his company uses, offers a more targeted starting point. According to the listing for the Steadybit connector in the Claude marketplace, Steadybit's AI can suggest chaos experiments tailored to a service and its weak points. The suggestions come from Steadybit's own AI. With the connector added, he can work in Claude against his own Steadybit tenant, where Claude can draft, create and run the experiments he decides to pursue.